**Q: I'm new to this. My system prompt is just a string, so where would the caching setting even go?**

A plain string has no place for it, so you restructure the system prompt first. For prompt caching in the Claude API, the system prompt becomes a text block that carries a `cache_control` field. In Python:

```python
if system:
    params["system"] = [
        {
            "type": "text",
            "text": system,
            "cache_control": {"type": "ephemeral"}
        }
    ]
```

In this snippet `system` is your original string and `params` holds the request parameters. The value of `params["system"]` is now a list containing one block, with your prompt in its `text` field. Keep the wording stable afterward, because a change of even one character invalidates the cache for the system prompt.